One question settles whether to process Claude's multi-tool responses by hand: does the application need direct control over execution, such as its own batching, its own call order, or its own error handling? If so, manual handling in the Claude API is the fit. If not, which covers most applications, the recommended route is to let the SDK handle responses containing several tool calls and format their results, a job done by the Tool Runner.